**Maintaining an integration that sets both a thinking budget and an effort level**

An inherited codebase sets an effort level and also `budget_tokens`, a token budget for thinking, on a model limited to extended thinking. The two work side by side: effort is matched to the task first, and the budget then reflects how deep the reasoning must go. Only one extended-thinking-only model accepts effort, Claude Opus 4.5. Maintainers should know that Anthropic-operated platforms have deprecated it, while partner-operated platforms decide their own retirement timing.